`max_content_tokens` sets the maximum length, in tokens, of content that the web fetch tool brings into context in the Claude Messages API, and `citations` enables citations for that content. Both are optional:

```json
{
  "type": "web_fetch_20250910",
  "name": "web_fetch",
  "citations": { "enabled": true },
  "max_content_tokens": 100000
}
```

The figure 100000 is an example value. Content beyond the limit is truncated; the limit is approximate and applies to text, not to binary content such as PDFs. Claude Managed Agents accepts `max_content_tokens` but has no `citations` setting for web fetch.